**My Zoom project uses `WEBHOOK_SECRET_TOKEN`, but other code I've seen uses `ZOOM_WEBHOOK_SECRET`. I assume they're the same secret under two names. Correct?**

Correct. The webhooks reference in the Zoom plugin, a partner-built Claude plugin in the anthropics/knowledge-work-plugins repository, marks `WEBHOOK_SECRET_TOKEN` as an alias and describes it as the "Same secret token under alternate naming." There is no second credential to look for. You find the value in the same place as `ZOOM_WEBHOOK_SECRET`: in Zoom Marketplace, under Event Subscriptions -> Secret Token. Of the two names, `ZOOM_WEBHOOK_SECRET` is the one the reference lists as required, for HMAC signature verification of webhook payloads, and the one it says to prefer for current implementations.